**A B2B developer with a mix-up**

*Our users are all companies, so I labeled the Claude login button "Link your Claude organization". It sounds right for business customers. Any problem?*

Yes, that label belongs to a different button. In Claude Platform OAuth (beta), "Link your Claude organization" is the phrase for the Linked billing button, and it isn't among the six phrases listed for sign-in.

If you like the "Link" wording, the sign-in list has two: "Link your Claude account" and "Link your Claude identity". The other four are "Sign in with Claude", "Sign up with Claude", "Continue with Claude" and "Log in with Claude". The split runs in both directions: the account and identity phrases are listed for sign-in, not for Linked billing.